Benchmark ranges for marketing metrics, such as 15-30% for open rate, are given for email alone; social media, paid search and social advertising, SEO/organic search, content marketing and overall marketing/pipeline get a definition and an explanation of what each metric tells you, with no range. That is how the six tables headed "Metric Definitions and Benchmarks" are laid out in the performance-report skill, which ships in the marketing plugin of Anthropic's knowledge-work-plugins repository.